**I assumed cloud sessions in Claude Code run forever. I left a long test run going in the background, came back much later, and it's vanished, though my chat is still there. What happened?**

Cloud sessions keep running after you close your laptop, but not indefinitely. A Claude Code cloud session stops after a period of inactivity, and the cloud VM it was running in is reclaimed.

Reopening the session restores your conversation history, which is why the chat looks intact. Background work that was still running when the session stopped doesn't come back. Your test run was in that category, so it's gone and you'll need to start it again.